Chloe Brown leads a sales team and has finally grasped why a common trait among her best closers says little about who will close well. She worries the insight will fade by next week, and her habit of pasting chat answers into a notes file leaves her with nothing she can practice on.

One diagnostic conversation with Claude Opus 5.5, in which Claude finds the misconception behind her confusion, can leave her with three artifacts to keep. The first is an interactive lesson built around her own misconception. The second is a workbook that applies the concept to her data, which she supplies by attaching a CSV or XLSX export. The third is a concept map that links the idea forward to related ones she will meet next. She asks for all three in her opening prompt.